The typed params of the Anthropic Go SDK cover the documented Claude API, so a body field that is undocumented needs another way in. One way works through the struct itself: call its `SetExtraFields` method. The other leaves the struct alone and supplies a request option with the call, namely `option.WithJSONSet()`, shown here setting a nested field.

```go
option.WithJSONSet("data.last_name", "Doe")
```